**Worked example: a hookify warning for rm -rf**

This example applies the rule-creation workflow from the writing-hookify-rules skill of the hookify plugin (anthropics/claude-plugins-official). A hookify rule shows Claude a message when its regex pattern matches.

The workflow begins by identifying the unwanted behavior, here running `rm -rf`. Next comes the tool involved, which is Bash, and then the event type, `bash`.

Step four is the pattern. A first draft of `pattern: rm -rf /tmp` would be too specific, a pitfall the skill warns about, because it matches only that exact path. The skill prefers `rm\s+-rf`. In it, `\s` means whitespace (space, tab or newline) and `+` means one or more, so both "rm -rf" and "rm  -rf" match.

The fifth step creates `.claude/hookify.{name}.local.md` in the project root, for instance `.claude/hookify.dangerous-rm.local.md`:

```markdown
---
name: warn-dangerous-rm
enabled: true
event: bash
pattern: rm\s+-rf
---

Dangerous command detected!
```

Testing comes last and can happen at once, since rules are read dynamically on the next tool use.

Other patterns are built from the same parts. `chmod\s+777` catches "chmod 777" with one space or more. `API_KEY\s*=` uses `*` (zero or more) to match "API_KEY=" as well as "API_KEY =". `(eval|exec)\(` relies on `|` (OR) to catch "eval(" or "exec(", and `console\.log\(` matches "console.log(". The remaining metacharacters in the skill's list are `\d` for a digit 0-9, `\w` for a word character (a-z, A-Z, 0-9, _), `.` for any character and `?` for zero or one.